**Human approval at the end of an unattended Claude Code run**

Anything irreversible, including a merge or a deploy, should wait for a person's approval when Claude Code has been working without supervision. So one question to settle ahead of the run is where its result goes and who approves it. Typical destinations for the result are a pull request (PR), a comment, or a summary, with the human approval coming after that.